Managing a directory listing for an MCP connector in the Claude directory covers three tasks: reading reviewer feedback, editing the listing, and checking the connector's metrics. For a published connector, those are health and usage metrics. In the developer portal, when the status is **Changes requested** or **Not approved**, selecting **View feedback** shows Anthropic's notes. The "Manage your directory listing" guide from Anthropic explains all three tasks.